**Error messages in Claude Code 2.1.108**

Claude Code 2.1.108 (April 14, 2026) improved its error messages in three ways. Server rate limits were distinguished from plan usage limits. Errors with 5xx or 529 status codes showed a link to status.claude.com. An unknown slash command produced a suggestion for the closest matching command.